**What travels between Anthropic and your key service**

While drawing an architecture diagram for a warehouse inventory chatbot built on Claude Platform, an engineer gets stuck on the arrows. If the team supplies its own encryption key, does the key get uploaded to Anthropic? Do the stored files flow through the team's cloud?

With customer-managed encryption keys (CMEK), the answer to both is no. Anthropic encrypts stored data with data keys, and the team's key wraps (encrypts) those data keys inside the team's key management service (KMS).

The diagram needs one kind of arrow across the boundary: data keys, which cross between Anthropic and the team's cloud to be wrapped or unwrapped. The team's key never leaves the KMS, and Anthropic keeps no copy of it. The stored data never goes to the KMS. On the diagram, the key belongs in the cloud box and the stored data in the Anthropic box.